Suppose Claude returns two tool calls in one turn, the application runs them in order, and the first one, `write_file`, fails. The application decides to skip the second call, `toolu_02`. Omitting its result is wrong, because the Claude API rule is one result for each `tool_use` block. The application sends a short explanation instead:

```json
{"type": "tool_result", "tool_use_id": "toolu_02", "is_error": true, "content": "Not executed: the preceding write_file call failed."}
```

The field that marks the skipped call is `is_error`, set to `true`.